# Sixteen models, four families: the shared EFS list

Companies that build products on Claude can, with Anthropic's approval, offer Enterprise Frontier Safeguards (EFS) to their own eligible customers. Under EFS, a customer's safety data sits in a bucket held by the company or by the customer. Two platforms use one and the same list of supported models for this customer traffic: the Claude API and Claude Models on Google Cloud (Anthropic managed). Every entry on that list is in beta on the Messages API.

The list is easiest to remember by family, because the counts of three, seven, four and two add up to 16.

| Family | Count | Versions |
| --- | --- | --- |
| Claude Fable | 3 | 5.2, 5.1, 5 |
| Claude Opus | 7 | 5.6, 5.5, 5, 4.8, 4.7, 4.6, 4.5 |
| Claude Sonnet | 4 | 5.6, 5.5, 5, 4.6 |
| Claude Haiku | 2 | 5.5, 4.5 |

Opus is the largest group and runs from Claude Opus 5.6 back to Claude Opus 4.5. Sonnet has three versions in the 5 series and a single earlier one, Claude Sonnet 4.6. Haiku contributes just Claude Haiku 5.5 and Claude Haiku 4.5. Version numbers do not carry across families: 4.5 appears for Opus and Haiku but not for Sonnet, and 4.6 appears for Opus and Sonnet but not for Haiku.

Thirteen of the 16 entries, namely all the Opus, Sonnet and Haiku models, are missing from two other platforms. Neither Amazon Bedrock (bedrock-runtime) nor Claude Models on Google Cloud (Google managed) lists a model from those three families for EFS customer traffic.